A memory store set to `read_only` in a Claude Managed Agents self-hosted sandbox is guarded against upload, while its downloaded files under `/mnt/memory/` remain writable. The agent's `bash` tool is able to alter them. After such an edit, subsequent tool calls in the same session see the altered contents, and they continue to see them until the store next changes that particular memory.